**We started a batch of long conversations on Claude Opus 5 and want to move them to Claude Fable 5.1 halfway through. Do I have to clean out the old thinking first?**

No, this upgrade needs no action. Claude Fable 5.1 reads `thinking` blocks (the reasoning blocks you replay in the `messages` array) produced by Claude Opus 5 and Claude Fable 5, among other earlier models. On the Claude API, change the `model` field and resend the history as it stands. The older blocks are kept and fed to Claude Fable 5.1, so the earlier reasoning stays usable. They also count toward your input tokens. The response field `input_transformations`, which lists blocks the API dropped or flagged, is `[]`.